**The restart step after a settings error in self-hosted Managed Agents**

The server restart is the closing step for every settings error on a self-hosted Claude Managed Agents server. It applies to mail errors such as `the server does not offer the upgrade`, to `console.url` errors such as `console.url carries a path`, and to `a key is written twice`. Use the same restart procedure as when setting up email. Order matters: search the server log first, make the fix, and restart after that.